**Filtering on `control_failed` alone should be enough, shouldn't it?**

*I figured only a person can mark a Security posture control as Failed, so I cut the actor condition.*

Put it back. Automatic changes in Security posture, such as an attestation ending (`lapsed`), keep the attestation's `status`. An activity from a `system_actor` can therefore carry `control_failed` although nobody attested anything new. The full sample rule over Claude Compliance API Activity Feed activities excludes those:

```sql
type == "org_security_control_attestation_updated"
AND status == "control_failed"
AND actor.type != "system_actor"
```

Translate it into the query language of your security information and event management (SIEM) system. With all three conditions, the alert means that someone attested to a control as Failed, and it prompts someone to follow up on that control.